**Q: Our firm keeps client information in a few different systems. Am I right that the Financial Advisors plugin for Claude only reads from the CRM?**

No, the CRM (customer relationship management system) is one of three kinds of data source. The Claude marketplace listing for Financial Advisors says the plugin works "using data from your custodian, CRM, and planning platforms." With that data, it is meant to carry out five kinds of work: preparing for client meetings, drafting follow-ups, reviewing portfolios for rebalancing, building estate and tax briefs, and running compliance checks. Your custodian and your planning platforms feed those tasks alongside the CRM.